A junior developer at a travel agency is writing his first request to set up a reusable agent configuration, and he can't tell which fields he has to fill in and which he can skip.

He is calling Create Deployment, `POST /v1/deployments`, in the Claude API's beta Managed Agents. Four body parameters are required: `agent`, `environment_id`, `initial_events` and `name`. The `name` is a human-readable label of 1 to 256 characters, so an empty string is too short. A minimal body looks like this:

```json
{
  "name": "Itinerary checker",
  "agent": "YOUR_AGENT_ID",
  "environment_id": "YOUR_ENVIRONMENT_ID",
  "initial_events": [
    {
      "type": "user.message",
      "content": [{"type": "text", "text": "Check the itineraries for conflicts."}]
    }
  ]
}
```

The parameters `async_tools` and `budget` are optional. He can leave both out at first and add them when he needs different tool-call behavior or a spending ceiling.